**Telling whether a sent Managed Agents event is still queued**

An event sent to a Claude Managed Agents session (a beta feature) can sit behind earlier events before it is handled. During that wait its processing timestamp is empty: Go shows `time.Time{}`, Java shows `Optional.empty()`, Ruby shows `nil`, Python and Rust show `None`, and the value is otherwise `null`. Once processing finishes, the time is filled in. The field to read is `processed_at`, which all events in the session history carry; look for `ProcessedAt` in C# or Go and `processedAt` in Java or PHP.